**Choosing who sets git identity in a self-hosted environment**

By default, a Claude Code self-hosted runner (public beta on Team and Enterprise plans) handles checkouts and leaves git identity and credentials to you, since you control its image and process environment. To commit under an identity of your own, such as a bot, put the identity and push credentials in the image's git config. To match the identity and commit signing of Anthropic-hosted sessions, let the runner write the config by starting it with `--configure-git`; push credentials remain yours to supply in the image.